Staging and production are mirrored for everything else at a survey-results explainer, so a developer asks whether customer-paid Claude usage needs a duplicate registration too, and whether live customers could later be shifted between the two.

With Linked billing, the beta Claude API feature that lets customers pay through their own Claude organization, a second OAuth app is optional. A new app starts in testing, so linking can be tried with the production app and its test users. A separate test app is allowed, and it has its own connections, test users, status, and operator service account, the account that bills linked customers.

Shifting customers between apps won't work, because a customer's connection functions only with the app that they linked. Real customers should link to one production app, and Linked billing should stay on that app for as long as the product offers it.